**Q: I've tracked rankings for years. My understanding is that the query panel skill in Automations.app's AI Search & SERP plugin covers classic results pages as well as AI answers. Correct?**

Yes. The plugin's Claude marketplace listing says ai-search-query-panel designs a query panel, meaning a set of search queries to track, for three kinds of things: whether an AI answer is present, citations, and traditional SERP (search engine results page) observations. That tracking runs across search intents. The listing also describes the panel as versioned and reproducible. Within AI Search & SERP, ai-search-query-panel is one of 12 independent skills.